**Reading the double braces in a Go search result literal**

Go code that sends retrieved text to the Claude API in a `search_result` block often contains `{{Text: "..."}}`. The outer braces belong to a slice literal, and the inner braces belong to one struct element whose `Text` field stores the passage. Written out with its type, the value is an `[]anthropic.TextBlockParam`, and its destination in the Anthropic Go SDK is the `Content` field of `anthropic.SearchResultBlockParam`.

```go
passage := "Send the API key in the Authorization header."

&anthropic.SearchResultBlockParam{
    Source:    "https://docs.example.com/auth",
    Title:     "Authentication",
    Content:   []anthropic.TextBlockParam{{Text: passage}},
    Citations: anthropic.CitationsConfigParam{Enabled: anthropic.Bool(true)},
}
```